**Do I have to answer advisor tool calls myself?**

*Every custom tool I've written for Claude needed me to run something and post back a result. I'm adding the advisor tool to a Go service. Do I call the advisor model and return its reply the same way?*

No. The advisor tool, currently in beta on the Claude API, is server-side. It has no `tool_result` round-trip, meaning your client doesn't execute the tool and then send a result block in a follow-up request, as it does for tools you implement.

Your part is configuration. The request's top-level model is the executor, and the model named on the tool is the advisor, which must be >= the executor. In the Go SDK you declare it with `anthropic.BetaAdvisorTool20260301Param`, call `client.Beta.Messages.New`, and include `anthropic.AnthropicBetaAdvisorTool2026_03_01` in `Betas`.